One flashcard in a quiz app for people studying cloud APIs reads: "Live text previews aren't stored, so are they treated differently under HIPAA from the rest of the agent service?" The app's developer needs the correct answer for the back of the card.

The answer is no. The previews are event deltas, a beta sub-feature of Claude Managed Agents that streams `event_start` and `event_delta` events while a response is being generated. Managed Agents is not eligible for HIPAA, and that status applies to all of its sub-features, event deltas included. It covers the `/v1/agents`, `/v1/sessions` and `/v1/environments` endpoints.

The card should not borrow the exception from a neighboring status. Self-hosted Managed Agents under Legacy ZDR is an exception to ineligibility for zero data retention (ZDR), whereas HIPAA ineligibility spans every Managed Agents sub-feature.